`subscriptions/listen` is the stream on which existing Model Context Protocol notifications arrive, and they arrive only while it is open. These notifications have no cursor, meaning no stored position to resume from. A disconnected client therefore receives nothing, loses whatever happened during the gap, and has no way to tell that it missed anything. MCP Events, a Beta extension, addresses these limits with cursors and with delivery modes that work without a live connection.